While reviewing an agent that writes product descriptions for a furniture shop, Lars finds that its grading criteria contain pound-sign headings and bulleted lines. A second agent's criteria are two ordinary sentences. He suspects that one of them is in the wrong format.

Both forms are valid. Lars is reading deployments (configured instances of an agent) through the `anthropic_beta_deployment` data source of the Anthropic Terraform provider, which is in public beta. The criteria are the rubric, which says how to grade the outcome, and when the rubric is given as text it appears in the read-only string `initial_events.user_define_outcome.rubric.text.content`. That content can be plain text or markdown, because the grader treats it as freeform text. The markdown rubric with headings and the plain two-sentence rubric both fit the attribute, so Lars has no format problem to fix.